A question or bug about a Claude cookbook may already have been reported, or the docs may already answer it. For that reason, anyone about to open an issue in anthropics/claude-cookbooks is asked to look through existing issues first, consult the Claude Documentation at docs.claude.com, and read CONTRIBUTING.md, which covers development setup and contribution guidelines. These three pre-filing checks come from the Claude Cookbooks Issue & Contribution Guidelines, stored at `.github/ISSUE_GUIDELINES.md`.